# Why a draft has a closing above the Outlook signature

A brief closing and a first name at the end of a Claude draft, with Outlook's own signature underneath, is expected behavior. It is the usual ending when no writing style guide exists or the guide doesn't cover sign-offs. A guide that does name a sign-off usually supplies the ending instead, and a guide stating that the user skips sign-offs results in none. Users who prefer something else can tell Claude. These rules govern reply drafting in Claude for Outlook, available on Pro, Max, Team, and Enterprise plans or third-party platforms and absent from Free.